**Clearing an invalid gateway authentication value in Claude Desktop**

While tidying a university lab's configuration, a systems administrator notices that Claude Desktop flags the gateway's automatic authentication setting as invalid, although researchers still get answers.

The flagged value is `inferenceGatewayAuthScheme: "auto"`. Claude Desktop v1.40609.0 (2026-08-27) deprecated it and accepted it until October 7, 2026, 12:00 PM Pacific Time. After that cut-off, `"auto"` is reported as invalid and the default applies. The default for this managed configuration key is `bearer`, so the app is already using the bearer scheme.

Either of two edits clears the report. The administrator can state the scheme explicitly:

```json
"inferenceGatewayAuthScheme": "bearer"
```

Alternatively, he can remove `inferenceGatewayAuthScheme` altogether, which gives the same result because `bearer` is the default.